**Want a one-line-per-person printout of monthly spend versus limit for Claude Enterprise, in Python. How do members with no cap show up?**

Put your Enterprise Admin API key (scope `read:spend_limits`) in `ANTHROPIC_API_KEY` and list effective limits through the Spend Limits API with the Python SDK:

```python
client = anthropic.Anthropic()

for effective_limit in client.beta.organization.spend_limits.effective.list(limit=20):
    scope = effective_limit.scope
    if scope.type == "user":
        amount = effective_limit.amount or "unlimited"
        print(f"{scope.user_id}: {effective_limit.period_to_date_spend} of {amount}")
```

An uncapped member has a null `amount`, so the `or` fallback prints "unlimited". `period_to_date_spend` is what the member has spent so far this month. Both values are strings in minor currency units, which are cents for USD. The SDK fetches more pages as the loop runs, so `limit=20` sets the page size and the loop goes on past 20 members.